An e-commerce pricing assistant already hands subtasks to copies of itself. Its developer has realized that reading supplier pages doesn't need the expensive model, though harder analyses still do.

In a Claude Managed Agents (beta) multiagent session, the roster, meaning the list of agents a coordinator may delegate to, can hold both options. The worker's agent ID string goes in `predefined_agents` next to `{"type": "self"}`, which stands for a copy of the coordinator. The worker has to be created first so that its ID exists. In Python:

```python
worker = client.beta.agents.create(name="Web researcher", model="claude-haiku-5-5")

multiagent = {"type": "multiagent_20261001",
              "subagents": {"type": "enabled",
                            "predefined_agents": [worker.id, {"type": "self"}]},
              "workflows": {"type": "enabled"}}
```

That dict becomes the lead's `multiagent` argument. The entry is only a reference: the worker runs on its own `model`, `system` and `tools`.